**If something breaks on Anthropic's side, will the Activity Feed send Access Transparency events without an index and fill it in later? Could events get dropped?**

Neither happens. While your organization is enrolled and its transparency log (beta) exists, each Access Transparency event goes into the log first, and only then does the Compliance API Activity Feed serve it.

Should a fault stop the feed from getting the event's log position, `transparency_log_leaf_index`, the feed holds the event back instead of sending it incomplete. The event is already in the log, so it is not lost. After the fault is remediated, it shows up on the feed with its index.